# SIGNALING_HAND_SHAKE_REQ in Zoom RTMS

SIGNALING_HAND_SHAKE_REQ, `msg_type: 1`, is the message the Zoom plugin's manual RTMS example (anthropics/knowledge-work-plugins) sends once the signaling WebSocket opens. It includes `protocol_version: 1`, `meeting_uuid`, `rtms_stream_id`, a random `sequence`, the `signature` and `media_type`. A Video SDK `session_id` goes in the `meeting_uuid` field too. The value `media_type: 9` combines AUDIO (1) with TRANSCRIPT (8).

```javascript
ws.send(JSON.stringify({
  msg_type: 1,
  protocol_version: 1,
  meeting_uuid: idValue,
  rtms_stream_id: streamId,
  sequence: Math.floor(Math.random() * 1000000),
  signature: signature,
  media_type: 9
}));
```